Priya runs a customer-support agent on Amazon Bedrock and keeps a spreadsheet of every place where her team's agents hold saved memory. The sheet is always out of date, and she wants the latest additions at the top without sorting by hand.

The List Memory Stores (Amazon Bedrock) endpoint, part of the beta Claude API, replaces that spreadsheet. A memory store is a named Managed Agents resource with a `memstore_...` ID that can be attached to a session. Priya's request is:

```http
GET /anthropic/v1/memory_stores
```

The answer is one page of memory stores, ordered newest first, so a store created this morning appears above one from last month. A single call returns only one page, 20 stores by default. If the response's `next_page` is not `null`, more stores remain, and she sends that value as the `page` query parameter to get them.